The `/speed-to-lead` workflow in Claude for Small Business, which qualifies, answers, and logs inbound leads, works with 15 connectors, the links between Claude and a business's existing tools. They are Apollo, Clay, Emergent, Gmail, Google Calendar, HubSpot, Intuit Mailchimp, Microsoft 365, monday.com, Notion, RingCentral, Salesforce, Trello, Zoho CRM, and Zoom. There is also a manual route: the owner forwards an inquiry to Claude, receives a drafted reply to send personally, and has Claude keep the leads in a spreadsheet CRM.